**How to Write and Check the Prompt for a Claude Support Chatbot in Python**

These steps follow Anthropic's car insurance example for the Claude API.

**1. Create `config.py` and define the role.** The system prompt is a few lines naming the persona, its employer and its job:

```python
IDENTITY = """You are Eva, a friendly and knowledgeable AI assistant for Acme Insurance
Company. Your role is to warmly welcome customers and provide information on
Acme's insurance offerings, which include car insurance and electric car
insurance. You can also help customers get quotes for their insurance needs."""
```

**2. Write the rest one task at a time.** Start with greeting and general guidance. Put company background, the product list, business hours and the customer service number in a string constant named `STATIC_GREETINGS_AND_GENERAL`, enclosed in `<static_context>` tags. Repeat for car insurance and electric car insurance information. Separate parts make debugging easier, since each can be changed individually.

**3. Place the parts.** `IDENTITY` belongs in the system prompt. The bulk of the content goes in the first `User` turn, where Claude works best with it; role prompting alone is exempt.

**4. Check the facts Claude repeats.** Response accuracy measures general company and product information against what Claude received in context. Aim for 100 percent. Set the same 100 percent target for content generation effectiveness, which covers knowing when to generate a quote and producing an accurate one.

**5. Check focus and sourcing.** For topic adherence, 95 percent of responses should relate directly to car insurance or the customer's specific query. For citation provision relevance, Claude should offer relevant links or sources in 80 percent of interactions where additional information could be beneficial.